**What you learn about a Bedrock agent right after creating it**

A newly created Claude Managed Agents agent on Amazon Bedrock (beta) is described in one object. Identity comes from `id` (for instance `agent_011CZkYpogX7uDKUyvBTophP`), `name`, `description`, `resource_arn` and `metadata`. History is in `created_at`, `created_by`, `updated_at`, `archived_at` and `version`, which starts at 1. Configuration is in `model`, `system`, `tools`, `mcp_servers`, `skills`, `multiagent` and `execution_identity`. This object, marked `"type": "agent"`, is the 200 response of Create Agent, `POST /anthropic/v1/agents`.